**`healthy` and `last_checked_at` in External Storage status**

`healthy` and `last_checked_at` appear in the `available`, `active` and `draining` statuses of External Storage, the Claude API's beta feature for buckets in an organization's own cloud account. `healthy` is a boolean that says whether the bucket passed its latest recorded check, and `last_checked_at` is the RFC 3339 time at which that check ran. Don't use `healthy` for monitoring: it can stay `true` after the bucket stops working.

```json
"status": {
  "type": "active",
  "healthy": true,
  "last_checked_at": "2024-10-30T23:58:27.427722Z"
}
```